**`oh no: Bun has crashed` in Claude Code**

Claude Code's runtime can print a crash report just before the shell's `Bus error` message. The report includes these lines:

```text
panic(main thread): Bus error at address
oh no: Bun has crashed. This indicates a bug in Bun, not your code.
```

The wording can mislead. When the session died because Claude Code's executable file became unreadable, the unreadable file caused the crash and Bun has no bug to blame. The report isn't guaranteed either: it can be absent if the runtime couldn't read the code that prints it.